**No files arrive and no error appears: an unlinked Claude connector**

When a remote MCP server's tools get no files from Claude, the files they return vanish from results, and the server sees no error, one possible cause is that the connector isn't linked to its listing. That happens when the server was added by URL, since this method creates no link. File transfers (uploads to a tool and downloads from it, built on an experimental extension) work only for connectors added from the Connectors Directory, connected at an address that exactly matches one on the listing.